**Third-party platform deployments of Claude for M365: unavailable features**

Third-party platforms (Amazon Bedrock, Google Cloud Vertex AI, Microsoft Foundry, or an LLM gateway) let an organization deploy the Claude for M365 add-ins without individual Claude accounts, but with fewer features. Dictation, working across apps, and icon search in PowerPoint aren't available. Connectors are limited to the MCP servers that the admin configures. A user who needs any of these should ask the admin about signing in with a Claude account instead.